**`redactedContent` in Claude extended thinking on Amazon Bedrock**

`redactedContent` is a field that appears in a Claude extended thinking response on Amazon Bedrock when safety systems flag the model's thinking. It takes the place of the readable thinking text and holds an encrypted byte string inside `reasoningContent`, while the message still has a text part with the answer. A developer cannot read the redacted content, but it remains functional. It can be passed back to Claude in future conversations without losing context.